Rafael, a QA engineer, wants a test clip to stream into a Zoom session from his Linux test rig a little at a time. He isn't sure how big each piece should be or how long to wait between pieces.

The virtual mic example in the Zoom plugin's Linux Video SDK guide, in Anthropic's knowledge-work-plugins repository, sends 16-bit PCM audio at 32000 Hz in 10 ms chunks. A virtual mic is a class implementing `IZoomVideoSDKVirtualAudioMic`, and `sender_` is the `IZoomVideoSDKAudioSender*` it stored in `onMicInitialize`. Each 16-bit sample takes 2 bytes, so `sampleRate * 2 / 100` gives the size of a 10 ms chunk. The loop calls `Send` and then sleeps 10 milliseconds:

```cpp
void onMicStartSend() override {
    // Load PCM audio file
    char* audioBuffer = LoadPCMAudio("audio.pcm");
    int length = GetAudioLength();
    int sampleRate = 32000;
    
    // Send in chunks
    int chunkSize = sampleRate * 2 / 100;  // 10ms chunks (16-bit = 2 bytes)
    for (int offset = 0; offset < length; offset += chunkSize) {
        sender_->Send(audioBuffer + offset, chunkSize, sampleRate);
        std::this_thread::sleep_for(std::chrono::milliseconds(10));
    }
}
```